**Our Claude for M365 traces have no user on them because staff don't sign in with Claude accounts. Any way to work out who ran a given session?**

There is one route, with conditions. Pick one of the session's completed `agent.stream` spans (the spans for model calls) in your custom OpenTelemetry collector and copy its `request_id`. Then search for the same message `id` in the logs of the service the add-in calls. That is your gateway, or your cloud provider when the add-in connects to it directly.

It works only if those logs both record that `id` and identify each user. A gateway token shared by all users doesn't identify anyone by itself, so a match there would not give you a name.